**Q: My scheduled task runs the same shell command every morning. Can I approve it permanently, or are lasting approvals just for connectors? Would it expire?**

Lasting approvals aren't limited to connectors. For scheduled tasks in Claude Desktop on third-party (3P), a lasting approval for built-in tools can cover a shell command, a file path, or a website, and it has no time limit.

You need the lasting kind because each scheduled run is a new session, and an approval for a single run ends with that run. Answer the prompt once with the option that lasts.

Websites have one caveat: the built-in browser has separate rules for sites on your private network.